Five concurrent requests and 60 requests per minute: an organization using Claude Managed Agents (beta) has to respect both numbers for one kind of resource. No split exists there between creating and reading, because a single group covers every operation. A job that updates many of these resources in parallel should keep no more than 5 calls in flight. The resource is Environments. For Agents, Sessions and Vaults, the rate limits list no maximum concurrency value.